`agentpolicy environment set` maps a self-hosted environment to a policy profile in the `openshell-policy/` demo of anthropics/claude-quickstarts. This operator's map is the only thing that picks a session's profile; by design, metadata on the session or the agent never does. The dispatcher refuses an environment missing from the map and logs `no profile for environment env_...; refusing`. A user who created their own self-hosted environment adds `ANTHROPIC_ENVIRONMENT_ID=env_...` to `.env` and maps it:

```
.venv/bin/agentpolicy environment set env_... hello
```